A computer science student is adding video calls to a class project. His code asks the client for the object that controls camera and audio, and the variable comes back empty.

In the Zoom Video SDK for web, that object is the media stream, obtained with `client.getMediaStream()`. The Video SDK troubleshooting guide in the partner-built Zoom plugin for Claude (anthropics/knowledge-work-plugins) explains that this call returns `undefined` or `null` when it runs before `join()` has completed. The fix is to await the join first and fetch the stream afterward:

```javascript
// WRONG
const stream = client.getMediaStream();  // undefined!
await client.join(...);

// CORRECT
await client.join(...);
const stream = client.getMediaStream();  // Works!
```

This order matches the lifecycle in the guide's checklist, `createClient() → init() → join() → getMediaStream()`, where getting the stream is the last step.